**Q: So my bot joins the Zoom meeting fine, I've set up my custom video source with the Windows Meeting SDK, and yet nobody sees any picture at all. I'm new to this. Where should I look first?**

Check the parameters you pass when joining. The Zoom plugin's send-raw-data guide for the Zoom Meeting SDK on Windows attributes a virtual camera that shows no video to `isVideoOff = true` in the join parameters. The fix it gives is to set that flag to `false`, so video is on and your virtual camera gets used. The guide's video bot example sets it like this:

```cpp
JoinParam4WithoutLogin& params = joinParam.param.withoutloginuserJoin;
params.isVideoOff = false;  // Video ON to use virtual camera
```